Being an Owner at the top level did not help the head of engineering at a hotel group. The team building the guest check-in kiosk has its own organization beneath the group's, and she cannot open that team's security review in claude.ai.

Access to an organization's Security posture page requires a role held in that organization, not in its parent organization. This applies to whatever gives access: **Owner**, **Primary owner**, or a custom role with **Owner access**, **Can manage**, or **Can view**. She needs one of these roles in the kiosk team's organization itself, and a custom role counts only if her role type on the Members page is **Custom**.

Two other limits are worth checking. A role gives access only if Security posture is available to the organization, and a member whose roles give none of this access cannot see the page.